# Threat model: what a hostile page can ask of a browser agent

**System.** An agent built with the browser toolset (beta, Python and TypeScript SDKs) lets Claude operate a browser through a driver, the code you supply to carry out calls such as `navigate`.

**Attacker.** Anyone who controls a page, or can inject text into one, can try to steer the agent, because Claude's next action depends on what it reads. The goals are reaching internal services, pulling files off the host, and triggering actions with real effects.

**Path 1: reading local files.** A `file:` URL lets Claude read files on the browser host. Egress rules, the network restrictions placed on the container, don't stop it.

**Path 2: running script.** A `javascript:` URL executes script in the current page. Turning `javascript_exec` off doesn't prevent this, and neither do egress rules.

Both paths exist because the SDK never checks a URL's scheme. The driver must refuse each scheme it isn't meant to open, including `view-source:` and `data:`. For most drivers, `http` and `https` are enough.

**Path 3: reaching internal addresses.** A URL policy, the function that approves or refuses `navigate` URLs, doesn't see clicked links or redirects. Either can land the browser on:

- link-local addresses, including the cloud metadata address `169.254.169.254`
- private network ranges
- loopback (`localhost`, `127.0.0.1`)

Egress rules on the container can block the first two groups. Rules enforced outside the container can't block loopback.

**Condition for use.** Until six steps are done, run the driver only against a throwaway browser. The steps are a URL policy, request interception, egress policy, confined or disabled uploads and downloads, `confirm` gating, and browser host isolation.